# Decision Guide: Checks Before Calling the Claude API Federation Rule Endpoints

This guide covers the Claude API's beta endpoints under `/v1/organizations/federation_rules`, which manage workload identity federation (WIF) rules.

**Which credential are you holding?**
If it is an Admin API key, stop, because none of the federation rule endpoints accept one. Each of them requires an OAuth access token with the `org:admin` scope.

**Where can you get that token?**
There are two routes. You can run `ant auth login --scope org:admin`, or the token can come from a workload identity federation rule.

**Are you working with the workspaces of a rule?**
Choose the call by what you want to do:

- To add a workspace, send `POST /v1/organizations/federation_rules/{federation_rule_id}/workspaces`.
- To see the rule's workspaces, send `GET` to that same path.
- To take a workspace off the rule, send `DELETE /v1/organizations/federation_rules/{federation_rule_id}/workspaces/{workspace_id}`, which names both the rule and the workspace.

**Are you writing a `BetaFederationRuleMatch` object?**
This object determines whether an incoming JWT (JSON Web Token) qualifies for a rule. Confirm that it has at least one of three fields: `subject_prefix`, `claims` or `condition`. Then rule out three cases that fall short of the requirement:

- A `subject_prefix` that is only a wildcard, such as `*`, does not count.
- An `audience` field by itself is not enough.
- An `iss` entry in `claims` that equals the issuer's own `issuer_url` is not enough either, since it narrows nothing.